"The collaboration paradox" is the name Anthropic's 2026 Agentic Coding Trends Report gives to a pattern found in the company's internal studies. Engineers reported using AI in roughly 60% of their work and achieving significant productivity gains, yet they also reported being able to "fully delegate" only a small fraction of their tasks. The report resolves this apparent contradiction by saying that effective AI collaboration requires active human participation.